The must-pass checks of `/claude-api hillclimb` run before round 1. That workflow improves a Claude-powered app through repeated rounds of editing and re-scoring on a fixed eval. Five of its checks examine the measurement itself. The eval must be able to detect the win being pursued. The mechanism behind the score, such as a tool or memory store, must be wired end-to-end. The headline number must recompute from raw per-case results. Grading of the baseline must be fair and correct. Finally, the model that served the requests and the runner's retry behavior must be verified.